A new engineer at a comic-book lettering service is handed a ticket that says "persist the connection's OAuth tokens." She isn't sure whether that means one value or several, and in her test runs only one credential came back.

In Claude Platform OAuth, the phrase covers two credentials. The first is the access token that `auth.claude.com` returns for a connection, which is the record of a link to your app. The second is the refresh token, which `auth.claude.com` returns with `offline_access`. The pair together make up the connection's OAuth tokens.

Her storage needs a field for the access token and a field for the refresh token. When no refresh token appears, `offline_access` is the thing to check, since the refresh token comes with it. Claude Platform OAuth is prerelease software offered as a Beta Service, and its parameters and behavior can change during the beta.